**Comparison: two ways tax-prep handles a missing connection**

A connector links Claude to an outside tool such as Notion or Canva. The tax-prep skill in Anthropic's small-business plugin has two separate instructions for a tool that is not available.

| | Preferred destination is not connected | Owner wants a tool that isn't connected or listed |
|---|---|---|
| Situation | The output preference is notion or canva, and that service has no connection | The owner asks for the tax flow to use the tool |
| Response | Deliver the visual artifact (the HTML packet cover) instead | Offer `build-connector` |
| Extra requirement | Say that the missing connection is why | Check the connector directory first, otherwise connect through Zapier |

The first case concerns delivery of the accountant packet. Claude is told to follow the owner's stored `Output preference`, found in the `## Business context` block under the shared style guide rule in `../../shared/artifact-style.md`, and a markdown file is never the default. A docx or md preference yields a DOCX or markdown file with the same content. With the connection in place, a notion preference yields a page in a named destination without overwriting, and a canva preference yields a Canva Doc: a fresh design on every run, named with the date, with tables converted to lists.

The second case concerns extending the workflow. The skill calls its named connectors "the tested paths, not a wall." The `build-connector` skill never hand-builds against a raw API. After the connection exists, the new tool joins tax-prep like any other optional connector and is subject to the same approval gates.